**Briefing for the admin who will accept the Platform Zero Data Retention terms**

You've been asked to accept these terms because you're an admin of the Claude Platform organization that creates our user profiles, which is the organization whose admin has to accept. The terms are a prerequisite for checking which of our customers ("end customers") may receive zero data retention (ZDR).

**Timing.** The eligibility steps must be finished before we offer an end customer ZDR on the models the check covers. Where Anthropic has given us a later date for a specific model, that date becomes the deadline for that model's steps. The terms themselves might still need to be accepted ahead of that date.

**Don't accept early either.** Accepting too soon can give ZDR to end customers who aren't eligible. Read the "Separate eligible traffic" guidance before you accept.

**Where to go.** The terms appear under **Programs** in the Verification Portal. For an organization on the Claude API, sign in at https://portal.anthropic.com/programs/platform-terms and select the organization. Amazon Bedrock is the exception: start in AWS instead.

**Stop and contact our Anthropic account team if any of these is true:**

- We accepted ZDR terms at an earlier point. These terms might not be needed.
- All of our offerings are non-promptable. Again, the terms might not be needed.
- The portal offers to link our organization to another one. We can't undo a link ourselves, so ask before agreeing to it.

Once the terms are accepted, tell the engineers, because the company gets Anthropic's eligibility list only after acceptance.